Repeating the issuing step carries one caution when you replace your own certificate authority (CA) on a Claude Enterprise MCP tunnel: don't overwrite the old Secret name you recorded. A repeat is needed if the stored `tls.crt` fails verification against the new `ca.crt`; correct any setup error first and revoke nothing. On Docker Compose the check is:

```bash
sudo cat /path/to/mcp-tunnel/data/tls.crt | openssl verify -no-CApath -no-CAstore -CAfile ca.crt
```

Helm pipes the Secret's decoded `tls.crt` into the same `openssl verify`. After `OK`, Helm installs run `kubectl -n mcp-tunnel rollout restart deployment/mcp-tunnel` and wait for old pods to disappear from `kubectl -n mcp-tunnel get pods -l app.kubernetes.io/component=gateway`.